**A 2 GB swap file for installing Claude Code on Linux**

A swap file gives Linux disk space to use as overflow memory, and it lets the Claude Code install complete on a server with little physical RAM. These four commands, run in order, create a 2 GB file at `/swapfile` and enable it:

```bash
sudo fallocate -l 2G /swapfile
sudo chmod 600 /swapfile
sudo mkswap /swapfile
sudo swapon /swapfile
```

With swap enabled, retry the Claude Code installation:

```bash
curl -fsSL https://claude.ai/install.sh | bash
```